**Q: I figured tool definitions go in the first request only, and the follow-up just carries the result. Is that what the Cookbook's customer service example does?**

It sends them every time. The Claude Cookbook customer service agent recipe (April 3, 2024) passes its list of tool definitions in the `tools` parameter on each Messages API call. That covers the first request with the user's question and the follow-up requests that carry tool results. Both use the same Python call:

```python
response = client.messages.create(
    model=MODEL_NAME, max_tokens=4096, tools=tools, messages=messages
)
```

Here `MODEL_NAME` is `"claude-opus-5-5"` and `tools` holds the definitions of `get_customer_info`, `get_order_details` and `cancel_order`. Between calls, only the contents of `messages` change.